**Feedback reports drafted by Claude after a problem in a session**

After something goes wrong in a Claude Code session, the user does not have to write the feedback report from scratch. Since version 2.1.247, Claude can prepare a draft, and the user reviews it and sends it from `/feedback`. The `feedbackDrafts` setting switches this off. The tool that Claude uses to produce the draft is called `SendFeedback`.